**`constraints/iam.allowedPolicyMemberDomains`: two ways past it for CMEK**

`constraints/iam.allowedPolicyMemberDomains`, known as domain restricted sharing, matters to Claude's customer-managed encryption keys (CMEK) only if the Google Cloud organization enforces it. In that case it blocks the grant that gives Anthropic's service account access to the Cloud KMS key. One fix is a project-level exception. The other is to allow Anthropic's Cloud Identity customer ID, which is obtained by contacting Anthropic.